Sixty seconds is the time that open calls get to end when a tunnel client stops in a Helm install of the Claude Enterprise MCP tunnel stack, unless the operator changes it. Calls that need longer can be given more room, up to a ceiling of 300 seconds. The value that sets this window is `gateway.drainSeconds`, shown here at its maximum.

```yaml
gateway:
  drainSeconds: 300
```